Ask Aya, the National Domestic Workers Alliance's support tool built on Claude, was tested in a beta with 35 English- and Spanish-speaking domestic workers. Anthropic's case study reports that 93% of them applied the advice it gave and 25% negotiated an increase in their pay. In addition, 61% said they felt more influence over their pay, and 50% felt more prepared to resolve conflicts with an employer.